**Why does a missing wait tool force me to replay a whole message thread? On stateless calls I'd just add it to the next request.**

The difference is what each request type accepts. On a message thread in the Claude Messages API, a continue request can't send `tools`, so it has no way to supply a wait tool entry that was never declared. If you hit `a request with a running or late result needs an entry for the wait tool` on a thread, replay the conversation in a new create request that declares the wait tool in `tools`.

A wait tool that was declared and later withdrawn by a `tool_removal` block is a separate case. There, you send a `tool_addition` block in the continue request that sends the result.